**How does my loop detect a server-side call that hasn't run yet?**

*I'm writing the response handler for a Claude Messages API agent that uses async tools alongside server tools and the MCP connector. What check tells me a server-side call is still outstanding?*

Look at each `server_tool_use` and `mcp_tool_use` block in the response. If no later block in that response carries its `id` as `tool_use_id`, the call has no result yet. The API runs it when your application sends the next request.

Next, branch on `stop_reason`. For `pause_turn`, send the response back with no `user` message after it. For `tool_use`, answer the `tool_use` blocks in one `user` message. For any other value, such as `max_tokens`, leave the response out of `messages`.